A startup founder has a board meeting next week and worries about being caught off guard by questions he hasn't anticipated. Section's leaders faced the same task and tried an experiment, described in Anthropic's case study on the company. In August 2023, CEO Greg Shove and COO Taylor Malmsheimer uploaded their board materials to several AI platforms. They asked each one to role-play as a board member and offer potential questions and feedback. After the real meeting, they compared their notes with what Claude had predicted. Malmsheimer reported, "Claude identified 92% of the feedback the board brought up." The steps were simple: upload the materials, assign the board-member role, request questions and feedback, then check the results against the meeting.